**Q: The install script finishes in my GitLab job on node:24-alpine3.21, but the job can't find `claude` afterwards. What did I miss?**

Most likely the PATH export. The Claude Code installer places `claude` in `~/.local/bin`, and that directory isn't on PATH in the `node:24-alpine3.21` image. The quick-setup job for Claude Code for GitLab CI/CD (beta) handles this in the last line of its `before_script`:

```yaml
  before_script:
    - apk update
    - apk add --no-cache git curl bash
    - curl -fsSL https://claude.ai/install.sh | bash
    - export PATH="$HOME/.local/bin:$PATH"
```

The first two commands update the package index and install `git`, `curl` and `bash`. The third runs the installer, and the fourth makes the `claude` command available to the job's script.